A JSON object whose `type` is `"service_account_workspace_member"` describes a service account's membership in a workspace. In the Claude API's example, it also carries `created_by_actor_id`, `service_account_id`, `workspace_id`, a boolean `implicit` set to `true`, and a `workspace_role` of `"workspace_admin"`. Those last two are example values rather than fixed ones. This object is the sample 200 response of the Get Service Account Workspace Member endpoint, `GET /v1/organizations/workspaces/{workspace_id}/service_accounts/{service_account_id}`.